**`server_tool_use` in `BetaManagedAgentsSessionUsage`**

`server_tool_use` is an optional field of `BetaManagedAgentsSessionUsage` in the Claude Managed Agents beta Sessions API. It holds the session's cumulative server-executed tool usage across all turns. Its value is either null or a `BetaManagedAgentsServerToolUsage`, an object that counts server-executed tool invocations broken down by tool. The field is absent until server-tool tracking is available for the session.

```
server_tool_use: optional BetaManagedAgentsServerToolUsage or null
```